Developers running Claude Haiku 5.5 on Amazon Bedrock have two ways to declare computer use. The first is the `computer_toolset_20260801` toolset, which is the model's general route for computer use. The second, which Claude Haiku 5.5 also accepts on Amazon Bedrock, is sent together with the `computer-use-2025-11-24` beta header and is the `computer_20251124` tool.